`login.microsoftonline.us` is the sign-in host for US Gov sovereign deployments of the Claude Office add-in. The claude-for-msft-365-install plugin gives the admin consent URL, the token issuer (`iss`) and the signing-key (JWKS) address on that host, in this order:

```
https://login.microsoftonline.us/<tenant-id>/adminconsent?client_id=<app-id>
https://login.microsoftonline.us/<tenant-id>/v2.0
https://login.microsoftonline.us/<tenant-id>/discovery/v2.0/keys
```

A validator pinned to the `.com` host rejects every request. Any AWS OIDC identity provider in the chain is subject to the same rule.